To display an advisor's guidance in an application's own interface, a Claude Managed Agents (beta) developer must first check which model the agent runs on. Readable advice is possible only if the agent's model is `claude-opus-4-8` or below. When that holds, the `advisor` member of the agent's `multiagent` block can name a plaintext advisor, a model whose advice the client can read, and `claude-opus-4-8` is one such advisor.